`/mnt/memory/<store-name>/` is the path where each attached memory store appears inside a Claude Managed Agents session container. A memory store (public beta) is a collection of small text documents that persists across sessions; on cloud sandboxes it is exposed as a FUSE mount. The agent works with this directory through the standard file tools: `bash`, `read`, `write`, `edit`, `glob` and `grep`. No dedicated memory tools exist.